**Q: Our team has its own wording for the end of commits and pull requests. Can an Agent SDK agent use ours instead of the `Co-Authored-By` line, or drop it completely?**

Both are possible with Claude Code's `attribution` setting, which has two keys. `attribution.commit` controls the `Co-Authored-By` trailer on commits, and `attribution.pr` controls the pull request footer. Give a key your own text to replace the default, or an empty string to remove it.

Pass the setting through the `settings` option. This TypeScript fragment removes both:

```typescript
settings: {
  attribution: { commit: "", pr: "" }
}
```

To use your team's wording, put it in those strings instead of leaving them empty. In Python, `settings` takes the same keys as a JSON string.